A security engineer at a retailer has a growing queue of requests to deploy AI agents and no consistent way to judge them. She needs a short checklist that works for every case. Anthropic's review process, described by Deputy CISO Jason Clinton in his CISO guide to agentic AI, assesses each agentic use case with four questions:

1. What untrusted content does it ingest?
2. What actions can it take, and on whose behalf?
3. What is the blast radius if it is misaligned?
4. What observability do I have?

Clinton says the four answers give a picture of the risk. The principle of least agency, granting the narrowest capability that still completes the task, then tells the reviewer what to do with that picture.